# Unbinding, updating and deleting a Claude Code agent proxy profile

An agent proxy profile is a named, reusable bundle of access policy that administrators bind to parts of an organization, where it applies to Claude Code sessions. The Compliance API activity feed, `GET /v1/compliance/activities`, records changes to an existing profile under separate activity types. Each one names the profile in `profile_id`, a value such as "capp_01HX...".

**Unbinding.** A `ccr_agent_proxy_profile_unbound` activity means the profile was detached from one scope, so its policy no longer applies to Claude Code sessions there. `scope_id` identifies the scope, and `scope_kind` says what sort of scope it is: "organization", "environment", "account" or "agent".

**Updating.** A `ccr_agent_proxy_profile_updated` activity means the profile's configuration was updated. If repository access moved, the optional `github_access_changes` array describes it, with one entry for every GitHub App installation affected, keyed by `github_installation_id`. An update that left GitHub access alone produces an empty array.

**Deleting.** A `ccr_agent_proxy_profile_deleted` activity means the profile itself is gone and its policy has been removed from everything it was bound to. Three numbers report what disappeared with it, and each has a companion flag:

| Count | Flag |
|---|---|
| `deleted_credential_count` | `deleted_credentials_unknown` |
| `deleted_destination_count` | `deleted_destinations_unknown` |
| `deleted_rule_count` | `deleted_rules_unknown` |

These counts are best-effort. A true flag says that the number could not be determined, so a 0 beside it is no evidence that the profile held no credentials, destinations or rules.